**Known values and explained choices in the same command**

A Claude Code slash command may need two kinds of input: a value the user already has, and a decision that makes sense only once the options are explained. Anthropic's plugin-dev plugin advises serving both in one command. The known value arrives as a command argument, and the complex decision is put to the user as a question with described options through the AskUserQuestion tool. This advice appears under the heading "Combining Arguments and Questions" in `interactive-commands.md`, a reference file of the command-development skill in the anthropics/claude-plugins-official repository.